**Why the cross-round scores always agree with the raw results**

Two separately written records of the same scores can end up disagreeing. Eval hill-climbing for a Claude-powered app (`/claude-api hillclimb`: change the app, rerun a fixed eval, repeat) avoids that by having the runner record per-case results in each round's `results.jsonl` and leaving the cross-round summary to be derived. Whichever report builder is used, full or lite, the computation is the same. The file produced this way, and never touched by the runner, is `trajectory/scores.tsv`.